The final delivery checklist of the datapack-builder skill, in the investment-banking plugin of Anthropic's financial-services GitHub repository, opens with three structure items for the data pack, the standardized Excel workbook that the skill builds. All required tabs must be present and in logical sequence. Each tab must have a clear header and title. The executive summary must be concise, meaning that it fits on one page.